**Q: Givebutter? What is it, and who uses it?**

A: Givebutter is a platform for fundraising and donor management, and its customers are nonprofits. Its listing in the Claude marketplace calls it "the fundraising and donor management platform trusted by tens of thousands of nonprofits." That number is the listing's own claim about the company's reach. Givebutter appears in the Claude marketplace because the company offers an app that connects a Givebutter account to Claude, which lets a nonprofit's team ask about donations, donors and campaigns in conversation.